**`metadata` is always `{}` in my Inference hooks requests. Is something broken, or should my schema require it to be empty?**

Nothing is broken, and a strict rule would be a mistake. In the Inference hooks prompt frame (the pre-inference JSON body sent for Claude Enterprise organizations), `metadata` is a reserved extension map of string keys to string values, and it is sent empty today. Your server should require nothing from it. Accept all three situations: the field is absent, the field is present, or it contains keys you have never seen. In a schema, model it as an optional string-to-string map that permits any key.